A coding bootcamp plans to give every student team its own separated area for a capstone project, with several hundred teams a year. The program director asks how long that can go on before something breaks.

On Claude Platform those areas are workspaces, and an organization can have at most 1,000 of them by default. Two kinds are left out of the count: archived workspaces and the default workspace. Archiving the workspaces of cohorts that have graduated therefore keeps them from using up the allowance.

At the limit, an attempt to create a workspace returns a `400` error with this message:

```
Workspace limit reached
```

The bootcamp's enrollment tooling can watch for that error. If it needs more than 1,000 unarchived workspaces at once, the organization's account team is the contact for more.